**I expected `ant messages create` to print only Claude's reply, but I got a block of JSON. Did I do something wrong?**

Nothing went wrong. The `ant` CLI outputs the full Messages API response object as JSON. A trimmed example from a `claude-opus-5-6` request:

```json
{
  "model": "claude-opus-5-6",
  "id": "msg_01YMmR5XodC5nTqMxLZMKaq6",
  "type": "message",
  "role": "assistant",
  "content": [
    {
      "type": "text",
      "text": "Hello! How are you doing today? Is there something I can help you with?"
    }
  ],
  "stop_reason": "end_turn",
  "usage": { "input_tokens": 27, "output_tokens": 20 }
}
```

The reply you wanted is inside `content`, an array of blocks. Around it, `type` is `"message"`, `role` is `"assistant"`, `stop_reason` here is `"end_turn"`, and `usage` reports `input_tokens` and `output_tokens`. To pull out a single field, use the built-in `--transform` query.